**Briefing: Anthropic's guide "Claude for the financial industry"**

*What the document is.* "Claude for the financial industry" is a guide that Anthropic publishes on claude.com, in the resources area of the site. Its audience is financial firms, and its listed reading time is 24 minutes.

*The argument it starts from.* The guide opens with a claim about the sector: "AI is rapidly transforming financial services." Anthropic links that change to the situation of the industry's executives. According to the guide, they face pressure in three areas:

- margins
- talent
- regulation

The guide says that executives under these pressures are embracing AI technology, and it describes what they are after as "faster, better answers." Both the account of the pressures and the account of the response are Anthropic's own characterization of the industry.

*What it covers.* Three kinds of content make up the guide. The first is a walkthrough that goes through each product. The second is a set of customer examples, taken from across the financial industry. The third is practical advice, in the form of tips on how to roll out Claude inside a firm.

*How the opening and the contents relate.* The opening claim gives Anthropic's explanation of why financial executives are turning to AI. The contents then address a firm's own adoption of Claude by covering the products, examples from customers in the industry, and suggestions for introducing Claude internally.